When a Claude Managed Agents tool call is waiting on you, because its policy is `always_ask` or because `auto` chose to pause, find the event that announced the call: `agent.tool_use`, `agent.mcp_tool_use` or `agent.custom_tool_use`. Take that event's `sevt_...` ID, not a `toolu_` ID, and send it as `tool_use_id` in a `user.tool_confirmation`. Multiple pending calls can be settled together in a single `events` request, with events like these:

```json
{ "type": "user.tool_confirmation", "tool_use_id": "sevt_abc123", "result": "allow" }
{ "type": "user.tool_confirmation", "tool_use_id": "sevt_def456", "result": "deny", "deny_message": "Read .env.example instead" }
```